Is the agent reusing cached prompt content at all? Daniel, who maintains a contract-drafting tool with a long system prompt, has been guessing from how fast replies arrive, and he would rather have a number.

His tool runs on Claude Managed Agents, the beta API whose Create Session endpoint (`POST /v1/sessions`) returns a session object with cumulative token usage. Inside `usage`, the optional `cache_read_input_tokens` field gives the total number of tokens read from the prompt cache. A value above zero means that the session has read cached tokens. Tokens spent creating cache entries are reported separately, under `cache_creation`.

```json
{
  "usage": {
    "cache_read_input_tokens": 0
  }
}
```

If Daniel converts the count into money, he needs the rate for his agent's model, because the price of a cache read differs by model and no single figure covers all of them.